Two engineers at an online furniture retailer are splitting a project: shoppers should be able to get live help on the checkout page from a support representative. Before dividing the work, they need to know which pieces exist and who builds what.

The Zoom Cobrowse SDK, as described in the get-started guide of the Zoom plugin for Claude, defines two roles in every cobrowse session. The customer, identified by `role_type=1`, integrates the SDK into their website. The agent, identified by `role_type=2`, uses an embedded iframe to interact with the customer.

That gives the engineers a natural split. One adds the SDK to the retailer's site for the customer side, and the other works on the page that embeds the agent's iframe. The same numbers, 1 for customer and 2 for agent, appear in the JSON Web Tokens that each role authenticates with.